**Q: What does `get_forecast` in the MCP Python weather tutorial actually do with the coordinates? Does it return the whole forecast?**

It returns only the next 5 periods, and it needs two requests to get them. In this Model Context Protocol (MCP) example, the tool first queries the National Weather Service points endpoint for the latitude and longitude, reads the forecast URL from `properties.forecast` in that response, and then fetches that URL:

```python
forecast_url = (points_data or {}).get("properties", {}).get("forecast")
if not forecast_url:
    raise ToolError("Unable to fetch forecast data for this location.")

forecast_data = await make_nws_request(forecast_url)

if not forecast_data:
    raise ToolError("Unable to fetch detailed forecast.")

periods = forecast_data["properties"]["periods"][:5]
if not periods:
    raise ToolError("No forecast periods available.")
```

`points_data` is the points response, and `make_nws_request` is the tutorial's request helper. A missing URL, missing forecast data or missing periods each raise a `ToolError`, which the client receives as a tool result marked as an error.